A plant that set up Claude for Manufacturing earlier may have its profile stored in `CLAUDE.local.md` or the project's memory; reconfiguring picks it up from that location and produces the new files. Three destinations are forbidden for the plant context the plugin writes: the folder where exports land, any shared or synced folder, and any file committed by a repository. The one correct destination for the `## Plant context` block is the file at `profile_path`, and the skill must state that path after writing.